A published listing in the Claude directory is not frozen. After it goes live, its developer can still update the MCP server or the plugin behind it, and can delist it. For a plugin bundle, the developer portal shows **Delisted** when the plugin isn't visible in the directory, and selecting **Relist plugin** asks for it back. Anthropic's "After publishing" guide covers updating and delisting.